**What to tell an Owner who must shut off the previous token**

To switch off a connect token that a Claude Enterprise MCP tunnel no longer needs, give the Owner or Primary Owner a short route. In claude.ai, go to **Organization settings > Tunnels** and open the tunnel's page. Locate the previous token by comparing its partial **Token** value. Then open the three-dot menu for that token, where the action is labeled **Revoke**. Confirm beforehand that every install of the tunnel stack has left that token, because one still using it would disconnect.